The listener pattern in the email-agent demo of anthropics/claude-agent-sdk-demos pairs TypeScript code with Claude subagents and supports five listed use cases. In smart categorization, AI determines the category and code applies labels. In sentiment analysis, AI detects urgency and code prioritizes. Content extraction has AI pull out structured data such as invoices and dates. Decision routing has AI classify while code forwards to the right team. With summarization, AI summarizes threads and code stores the result in a database.